`/review` in Claude Code accepts the same effort levels and flags as `/code-review`, the command it aliases. The effort level is one of `low`, `medium`, `high`, `xhigh`, `max`, or `ultra`. The flags are `--fix`, `--comment`, `--include-nits`, `--include-pre-existing`, and `--max-findings`, which takes a number `n`, `all`, or `default`. An optional PR number, branch, or path comes last.

```text
/review [low|medium|high|xhigh|max|ultra] [--fix] [--comment] [--include-nits] [--include-pre-existing] [--max-findings n|all|default] [pr#|branch|path]
```